Four caller values can be listed on a text editor, web search or web fetch tool entry in a Claude Messages API request. One is `"direct"`; the other three are `"code_execution_20250825"`, `"code_execution_20260120"` and `"code_execution_20260521"`. They go into an array rather than a single string, and the field may be left out entirely. That field is `allowed_callers`, accepted by the three text editor versions as well as `web_search_20250305` and `web_fetch_20250910`.

```json
"tools": [
  {"type": "web_fetch_20250910", "name": "web_fetch", "allowed_callers": ["code_execution_20260120"]}
]
```